**Telling a streamed response from a buffered one**

Events that appear gradually while a response is generated indicate proper streaming, and events that land all at once when the response finishes indicate buffering. An administrator of third-party (3P) Claude Desktop can observe which of the two an LLM gateway produces from a terminal. The test targets the same hostname that Claude Desktop clients connect to, and it consists of a streaming request to `POST /v1/messages` sent with `curl -N`.